A developer watching a Claude Managed Agents (beta) multiagent session may notice that some tool calls made by subagents are missing from the session's event stream. That is by design: the stream carries what the coordinator (the agent that delegates work) does, along with status changes of threads and messages passed between them. Drilling into a particular subagent takes a per-thread endpoint such as `GET /v1/sessions/{sid}/threads/{tid}/stream`. The condensed session-level stream is called the primary thread.